"Cyber at the Frontier, Level 1" is an Anthropic workshop intended for two groups. One is security individual contributors and leaders, ranging from engineers and analysts to managers, directors and VPs. They may work in application security, security operations, cloud and infrastructure security, IT, or risk and compliance. The other group is engineering leaders who own the security of their code.